A release coordinator notices that her team's Mac client and its Unreal client were last updated months apart, and nobody can say offhand which versions each app is running. A launch date is near.

The partner-built Zoom plugin for Claude has guidance for her in its "Native Meeting SDK Multi-Platform Delivery" flow, which covers embedding Zoom meetings on Android, iOS, macOS and Unreal. Step four of the typical flow is to maintain a version matrix and run upgrade checks per platform before release. The version matrix is a record of versions across the platforms, and the upgrade checks are done for each platform separately, ahead of shipping. The step supports one of the flow's listed use cases: needing version-drift guardrails and staged rollout checks per platform. She starts the matrix and schedules a check for every client before sign-off.